**Add custom connector in Claude Desktop and Claude.ai**

"Add custom connector" is the setting through which Claude Desktop and Claude.ai users connect to a remote MCP server. The path is Settings → Connectors → Add custom connector. The `build-mcp-server` skill in Anthropic's `mcp-server-dev` plugin attaches a warning to this instruction: `claude_desktop_config.json` is not the place for a remote server, because remote servers configured in that file are ignored.